**Q: Running `claude -p` on my Mac, an MCP request failed saying it was sent without my credentials, but that they're "available now". How can both be true?**

It's a matter of timing. In a `claude -p` (non-interactive Claude Code) or Agent SDK run on macOS, the keychain can become readable after a request has already gone out without the stored MCP sign-in. That request fails with:

```text
A request to MCP server "<name>" was sent without your stored credentials, so the server rejected it. The credentials are available now. Try again.
```

For `claude -p`, run the command again. Before v2.1.307, a `claude -p` or Agent SDK run on a Mac with a locked login keychain reported the server as needing authentication instead.